**A notification that should say what was recoded**

A catering company's bookkeeper wants a message whenever someone changes the event code on a Claude Enterprise project. The developer's poller compares `updated_at` between runs and sometimes notices nothing.

Those codes are project tags, available to eligible Claude Enterprise organizations, and a tag change might not change `updated_at`. The Compliance API's Activity Feed records the change as a `claude_project_tags_updated` activity, which the poller should read instead.

The activity alone can't fill the message. It lists the IDs of the tag keys that changed, never a key's text or a value. To get the key's text, the developer gets the tag key by its ID with an Enterprise Admin API key that has the `read:project_tags` scope. For the current value, the poller calls Get project details and reads the `tags` object.